Now and then, a wedding seating-chart agent on Claude Opus 5.5 drags a guest's name to a blank patch of floor plan. The developer opens the saved responses to see what the model was aiming at and finds actions with pixel positions but no reasoning text.

Both observations have an explanation. With the computer use tool, Claude outputs coordinates for its mouse actions, and it might make mistakes or hallucinate when producing them. The missing text is a default: models that support the `computer_toolset_20260801` toolset, Claude Opus 5.5 among them, leave thinking text out unless it is requested.

Setting `display: "summarized"` on the request's thinking configuration returns summarized thinking, a condensed account of the model's reasoning. Reading it next to the screenshot and the chosen coordinates can help the developer understand what Claude intended and identify where the problem lies.